Reviewing a colleague's work on an assistant for a furniture manufacturer, an engineer finds instructions that point to `reference\guide.md`, a rules file called `doc2.md`, and a folder holding `docs/file1.md` and `docs/file2.md`. Nothing in those names says what is inside.

The assistant is an Agent Skill, a directory that Claude navigates like a filesystem, starting from `SKILL.md`. Three authoring habits make its files discoverable:

- **Forward slashes.** Write `reference/guide.md`, even on Windows. Unix-style paths work across all platforms, and backslash paths cause errors on Unix systems.
- **Descriptive names.** `form_validation_rules.md` announces its content, which `doc2.md` does not.
- **Grouping by domain or feature.** `reference/finance.md` and `reference/sales.md` replace the two numbered files.

After renaming, the engineer updates the references in `SKILL.md` so that they match the new paths.